The manager of a gift shop would like the back-office assistant's digest produced on a timetable, with nobody opening a chat to ask for it. The engineer who supports him looks through the anthropics/commerce-agents repository for something a job scheduler can launch.

The answer is `scheduled-digest/`, a folder inside the `merchant-agent/managed-agents` directory. It contains a headless digest run, meaning a run without an interactive interface, and it is meant for a job scheduler. One detail matters when the engineer plans the setup: although the folder sits next to the manifest and MCP server of the Anthropic-hosted merchant agent, the digest runs on the Messages API runtime rather than as a Managed Agents session.